**Q: Since Zoom's CRM-Sample lives under Zoom's own GitHub account, I can treat its requests and responses as the definitive spec for the Phone API, can't I?**

The partner-built Zoom plugin for Claude advises against that. Its phone skill reference, `crm-sample-validation.md`, says to treat the sample "as architectural reference, not canonical API contract." In other words, use it to learn how such an app is structured, not to settle what the API returns. The reference adds two instructions: apply migration-safe normalizers for call history fields, and validate each endpoint payload against the current Zoom Phone API docs. Its review found, for example, that the sample still mapped responses via `data.call_logs`, a legacy shape, while migration docs push toward call history/call element shapes.